**Six good replies, thousands of listings**

Viktor leads a team whose property app has Claude write viewing confirmations through Claude Platform. He read six replies from the improved prompt, liked them all, and now must decide whether to roll it out across every listing the app handles.

Six replies can't settle that. Reading a few of Claude's replies helps spot particular faults, such as stray Markdown or unfilled blanks, but it can't show how well a prompt works across all of an app's inputs.

For that decision Viktor needs an eval: a test on his own cases that gives him a number to decide from. The cases come from his own app, meaning its listings and bookings. The Introduction to evals course is the next step that Claude Academy recommends.